**Q: We're renaming a dev server, and I'm new to managing Claude Desktop. Our list of allowed SSH hosts comes from the admin console. What's the safe order for swapping the old name for the new one?**

Do it in two stages. When the Enterprise Admin Console or a bootstrap server delivers `sshHostAllowlist`, add the new entry first and keep the old one. Remove the old entry only after Claude Desktop has restarted on users' devices. Plan that removal with care: from Claude Desktop 19.28495.1, removing a host can end the sessions and terminals running there. Claude Desktop 20.24353.0 or later also accepts the swap in one change, provided that you make no other change needing a restart at the same time.